Austin Ray, a Staff Software Engineer at Ramp, described his coding setup on Office Hours with Boris Cherny as "pretty vanilla": iTerm2, no IDE these days, and as many panes as his monitors can handle. His Claude Code configuration is barebones, with few plugins, skills or MCPs and a pretty simple CLAUDE.md, inspired by Cherny's Twitter posts. He also makes a good amount of use of subagents and adversarial review. Ray thinks the vanilla setup is the best way to learn the models.